Profiles built on IAM Identity Center, `aws login`, or `credential_process` don't work with the self-hosted Agent Proxy for Claude Code, which refuses them, and a person's sign-in or access keys shouldn't be given to its account. The proxy looks for credentials the way the AWS SDK does, in places such as the EC2 instance profile, an ECS task role, EKS Pod Identity, an IAM role for its service account, or `AWS_*` environment variables. What it finds becomes the proxy's AWS identity, needed when the secrets file has `aws-secretsmanager:` material or an `identity: aws_credentials` entry.